`span.model_request_start` and `span.model_request_end` mark the two ends of a model request in the Claude Managed Agents event stream on Amazon Bedrock (beta). The start event is emitted when the agent initiates a model request. It has the fields `type`, `id` and `processed_at`, the last being a date-time timestamp of when the request started. The end event is emitted when a model request completes. Their object types are `BetaManagedAgentsSpanModelRequestStartEvent` and `BetaManagedAgentsSpanModelRequestEndEvent`.